**Q: I work on LLM pipelines and wonder about caching. How much context reuse did CircleCI get out of Claude in production?**

According to Anthropic's CircleCI case study, CircleCI achieved 90%+ prompt cache efficiency in production with Claude. The case study explains the figure as meaning that context was reused across workflows rather than reprocessed. The result is listed among CircleCI's achievements with Claude, the model behind Chunk, its autonomous agent for identifying and resolving CI/CD maintenance issues. It is CircleCI's own production result as reported in that case study, which does not break the number down further.